**Does appended system context expire after one turn?**

It does not. Context appended at the system level in a Claude Managed Agents session (beta) applies to the turn in progress and carries on into later turns. A note telling a reporting agent to use metric units, for example, is not confined to the turn in which it was sent. The event that does this is `system.message`. Before relying on it, confirm that the agent's primary model supports it, since that is the only model against which support is checked.